An application that needs to change Claude's effort level partway through a conversation puts `effort` in a system message's `output_config`. This capability is called per-message `effort`, and requests enable it with beta `mid-conversation-output-config-2026-07-01`. Sending that header is enough for any organization on Google Cloud Vertex AI or the first-party Claude API. Amazon Bedrock, Microsoft Foundry and Claude Platform on AWS offer it in beta as well, each with its own model limits.